About 103 endpoints, and no update since November 2018: that is how the Zoom plugin for Claude, in its OpenAPI reference within anthropics/knowledge-work-plugins, describes Zoom's machine-readable spec for its current API version. Those endpoints make up a subset of the full API, and the spec is marked deprecated. The file in question is `openapi.v2.json`, the Zoom API v2 specification in Swagger 2.0 JSON format, which can be downloaded from the github.com/zoom/api repository.